`servers/list` and `servers/show <name>` are the `mcpdo` commands that read catalog entries from disk, meaning the saved Model Context Protocol (MCP) servers that can be connected. The `connections/*` commands cover a different set: what the background daemon, `mcpdod`, currently holds. `mcpdo` is experimental and ships in the `@modelcontextprotocol/inspector` package.

```bash
mcpdo servers/list        # catalog entries you can connect
mcpdo connections/list    # what's open
```